The Anthropic SDK and the `ant` CLI carry out the Workload Identity Federation token exchange for a workload. On the first request they trade the identity token for an access token. Ahead of that token's expiry, they read the identity token again and exchange it anew. A workload calling the Claude Admin API with curl does this work itself: it swaps its JWT for a short-lived `org:admin` bearer token through the same token exchange as any federated workload, then sends it in the `authorization: Bearer` header.